`callable_agents` is the field for multi-agent delegation in Claude Managed Agents. The managed-agent README in Anthropic's `anthropics/financial-services` repository labels it a research preview and says that it supports one delegation level. An orchestrator, the agent at the top, can call workers, but those workers cannot call further subagents. A resolved entry in that repository's templates looks like this:

```yaml
callable_agents: [{type: agent, id: <created-id>, version: latest}]
```